**Calling another mod's noun without copying its types**

One Claude Code mod (a plugin built around a hooks module) can call a noun that another mod added to the `$` object, as `diff` would with `$.telemetry.log(…)`. The caller never duplicates the types. It reads the owner's noun contract, the `types/index.d.ts` file, so the call in `diff` checks against the current state of the `telemetry` contract. Helpers that need one of those types by name import it by path from the owner's types folder. What makes the contracts visible across mods is the include pattern `*/types/**/*.d.ts` in `mods/tsconfig.json`.